A support conversation that begins as text and moves to live video without leaving the iOS app has to keep its case context as the session state changes. Both requirements, the in-app switch to video and the persisted context, make up a Zoom Video SDK scenario in the partner-built Zoom plugin for Claude, hosted in Anthropic's knowledge-work-plugins GitHub repository. The plugin's name for it is "iOS-first support escalation."